Running a command or editing a file on an agent's behalf takes an isolated place, and in Claude Managed Agents that container, VM or similar workspace is called a sandbox. Answering API requests, driving the agent loop, and keeping agents, sessions and session history are the duties of a separate part, called the service. These are the two pieces of Managed Agents that a customer is able to host.